Executing a tool and getting a yes or no on a call are the two jobs left to your own code when you write the Claude Managed Agents event loop for custom (client-run) tools by hand in TypeScript. Both jobs take the same inputs: which tool the agent asked for, and with what arguments. An `agent.custom_tool_use` event from the beta SDK's session stream supplies them as `event.name` and `event.input`. You pass that pair to an executor, for instance `callTool(event.name, event.input)`, and to an approval function, for instance `approvedByUser(event.name, event.input)`. The approval function is needed for calls whose `evaluated_permission` is `"ask"`.